**`BetaExternalKey`, the response of Create External Key**

`BetaExternalKey` is what the beta Claude API endpoint `POST /v1/organizations/external_keys` returns. Its fields are `type` (the value `"external_key"`), `id`, `attachment`, `created_at`, `updated_at`, `display_name`, `geo`, `provider_config` and `user_profile_id`. The two timestamps are date-time strings. `user_profile_id` holds the ID of the user profile the key is bound to, or null when there is no binding.